# Defaults, `null` and removal compared across the `traces` settings of `anthropic_beta_telemetry_destination`

In the Anthropic Terraform provider (public beta), `anthropic_beta_telemetry_destination` describes an OpenTelemetry endpoint that receives spans. The settings in its `traces` block treat omission and `null` differently.

| Setting | Left out on create | Meaning of `null` |
|---|---|---|
| `content_mode` | `metadata_only` | On update, sets `metadata_only` |
| `enabled` | true | Not allowed |
| `endpoint_url` | Traces go to the destination's `endpoint_url` with `/v1/traces` appended | Same as omission on create; removes the URL on update |
| `max_content_bytes` | No bound, so only the API's maximum applies | No bound, as with omission on create |

Two settings keep their current value when you delete them from the Terraform configuration.

The first is `content_mode`, which decides what exported spans contain. It accepts `"metadata_only"` or `"content"`, and the latter adds model prompts, responses, and tool inputs and outputs. A destination set to `content` goes on exporting content after the line is removed. Going back takes an explicit `content_mode = "metadata_only"`.

The second is `enabled`, which decides whether the destination receives traces. Removing it does not restore the default, so switching traces back on takes an explicit `enabled = true`.

For the other two, `null` means the absence of a setting. Once an update removes `traces.endpoint_url`, the API posts traces to the destination's `endpoint_url` with `/v1/traces` on the end; a change to that URL alone leaves the registered headers in place. `max_content_bytes` is the most bytes of content one exported span can contain. Valid values run from 1 up to the API's maximum, and the error returned for a larger value states that maximum.